**Briefing: Claude Code Releases 1.0.69 to 1.0.77, with Later Follow-Ups**

*Models.* Claude Code 1.0.69 upgraded Opus to version 4.1. Version 1.0.77 then put a new setting in `/model`, named Opus Plan Mode. With it selected, Opus runs only in plan mode and Sonnet handles everything else.

*Long-running shell work.* Background commands shipped in 1.0.71. Pressing Ctrl-b sends any Bash command to the background so that Claude can keep working. Anthropic's changelog describes the feature as "great for dev servers, tailing logs, etc."

*Status line.* Also in 1.0.71, the status line became customizable: `/statusline` lets users add their terminal prompt to Claude Code. A follow-up in 1.0.85 added session cost info to the input that the status line receives.

*MCP.* Version 1.0.73 made two changes to how Claude Code handles MCP servers. Multiple config files could now be passed at once:

```bash
claude --mcp-config file1.json file2.json
```

In addition, an OAuth authentication flow could be cancelled by pressing Esc.

*Linux.* The 1.0.73 release added support for Alpine and musl-based distributions, with one condition: ripgrep, a search tool, had to be installed separately. In 1.0.84 Claude Code began using a built-in ripgrep by default, and setting `USE_BUILTIN_RIPGREP=0` opts out of that behavior.